**Q: We never set `desktopHome` in Claude Desktop. Our chat tab keys still control the view, right?**

Not necessarily. Claude Desktop v4.29.0 (2026-10-27) changed this managed key: from November 10, 2026 (12:00 PM PT, by the device's clock), leaving it unset opened Unified Claude at the next launch. With Cowork on, unset read as `standard`, under which `chatTabEnabled` and `chatAdvancedFileAnalysisEnabled` have no effect.

That release had one exception. A deployment with Cowork on that set `chatSessionRetentionDays`, without setting `coworkSessionRetentionDays` to the same number of days, kept its current view. Earlier releases were unchanged.

Later versions went further: v4.4212.0 (2026-10-29) read unset as `standard` even with `coworkTabEnabled` set to `false`, and v4.16336.0 (2026-11-03) did so even where `chatSessionRetentionDays` is set.